**Auto mode catches anything dangerous before Claude touches my Gmail or Drive, right? So it's as safe as approving things myself?**

That overstates it. In Auto mode, actions Claude takes through the Google Workspace connectors (Gmail, Google Calendar, and Google Drive) can run without asking you. Claude still stops to ask in two cases: when an automated check flags the action as risky, or when your organization requires approval.

The automated check can miss risky actions, so it doesn't replace your own review. If you want to approve actions such as sending an email or trashing a Drive file yourself, use Manual instead of Auto.